**Q: `<<YAML` or `<<'YAML'` for `ant` request bodies? Do the quotes matter?**

They do; use `<<'YAML'`. Quoting the delimiter turns off shell expansion inside the heredoc, so the `ant` CLI for the Claude API receives the body as you typed it. A full example for the beta Managed Agents resource:

```sh
ant beta:agents create <<'YAML'
name: Research Agent
model: claude-opus-5-6
system: |
  You are a research assistant. Cite sources for every claim.
tools:
  - type: agent_toolset_20260401
    default_config: {permission_policy: {type: auto}}
    configs:
      - {name: web_fetch, enabled: true}
      - {name: web_search, enabled: true}
YAML
```

The `system: |` line starts a multi-line prompt, and the bare `YAML` line closes the body. Both web tools are on because a research agent needs the web; otherwise set both to false.